Leila, an operations lead at a consulting firm, wants to separate company plugins from the ones individual staff keep for themselves. Until now she has guessed from the titles.

The Plugin object in the Plugins API, offered to Claude Enterprise organizations only, states ownership in its `owner` field. When the Plugin lives in a plugin marketplace the organization owns, `owner` has the type `organization`:

```json
"owner": { "type": "organization" }
```

When it lives in one member's personal plugin marketplace, the type is `user` and a `user_id` comes with it:

```json
"owner": { "type": "user", "user_id": "user_01WxYzAbCdEfGhJkMnPqRsTu" }
```

Leila can sort on `owner.type` and drop the guesswork. A Plugin uploaded through Create Plugin, `POST /v1/organizations/plugins`, is organization-owned.